Anthropic's Code Modernization Playbook suggests an iterative way to begin: development teams might start by refactoring non-critical modules or by migrating systems that have fewer dependencies. Doing so builds confidence and experience, and it lets the organization learn and refine its modernization practices before it takes on core business systems. The playbook also says that success in these early projects builds organizational support and supplies concrete examples of value delivery that justify larger investments.